During a product launch, a support lead named Aisha mentions `@Claude` in Slack while plenty of other requests are going out, and Claude replies, "That message didn't get through to Claude." She assumes her account lost permission and considers asking an admin to reconnect something.

The cause is timing. In Claude Tag, this message means requests arrived faster than Claude accepts them at that moment. It is one of the specific messages Claude posts in place of the generic "Something went wrong starting a session" when it can name why a session didn't start, and it appears before any work begins. Aisha waits a few seconds, then mentions Claude again. A refused permission check has different wording: "You don't have permission to start a session here."